**Briefing: what Claude Cowork does during customer discovery**

Claude Cowork is the Claude workspace for longer knowledge work, such as pulling from many sources and producing a finished document or spreadsheet. Anthropic's Founder's Playbook, a guide to building an AI-native startup, assigns it several jobs in the Idea stage, when a founder is interviewing potential users to validate a problem.

**Finding people.** According to the playbook, Cowork can take the founder's target profile (job titles, company types and seniority levels) and research and compile a structured list of prospects, enriched with LinkedIn profiles and verified contact information. It then drafts personalized outreach emails at scale, each tailored to the person's role and context.

**Managing replies.** The playbook says that as responses arrive, Cowork connects to Gmail and Google Calendar via MCP to manage the thread, handle scheduling requests and get interviews on the calendar. Follow-up drafts are generated on a defined cadence, for instance a day-seven follow-up for contacts who haven't responded. The tracking sheet is updated as each step completes.

**Setting it up.** In the outreach exercise, the founder hands Cowork the validated target profile and requests three things: a prospect list, a personalized outreach sequence, and a tracking sheet with columns for outreach status, follow-up cadence and interview completion. Cowork runs the coordination while the founder prepares for the conversations.

**Reading the results.** Once a batch of interviews exists, the full set of notes goes through Cowork to surface recurring themes, contradictions and the strongest signals in both directions. The founder takes that synthesis back to Claude and asks it to flag where their own read of the data might be pattern-matching to what they want to hear.